**Screen automation needs informed consent to its fragility**

Reaching a plant system by automating its screens is fragile, and a customer who wants that route must understand the fragility and accept it explicitly before any building starts. Without that acceptance the work does not go ahead, and Claude's default position is to recommend against the approach. In Anthropic's Claude for Manufacturing plugin this option is Tier 6, and the condition is one of the approval gates in the `custom-connector` skill.